**We relocated over the weekend and now Claude requests from the new building are blocked. Nothing else changed. Why, and can the fix be scripted?**

If your organization's IP allowlist is on, check it first. The move to a new IP address is enough: the allowlist blocks requests from that address until someone adds it.

The fix can be automated with the beta Admin API (header `anthropic-beta: admin-ip-allowlist-2026-10-22`), which lets your own systems add the new address, remove ranges that you no longer use, such as the old building's, and read the list for an audit. Run the script from an address that is already listed, because that's required while the allowlist is on. A write replaces the whole list, so include every range you still need.